**Q: I spend most of my day in Claude Code and I'm tired of switching windows to check on my PlanetScale setup. If I add the PlanetScale plugin from the Claude marketplace, what could I actually do without leaving?**

Four kinds of work are covered from within Claude Code. You can browse your PlanetScale organizations, databases, branches and schema. You can run queries against your data. Slow queries can be surfaced through PlanetScale Insights. Organizational and account information is available too. The plugin does this through its authenticated MCP server, which connects Claude directly to your PlanetScale databases.